Tomás has just joined a logistics company, and his teammates keep mentioning packaged workflows that Claude Code can follow. He wonders whether he has to start them himself each time and whether he must write them all from scratch.

These packages are Claude Code skills, which bundle workflows, reference materials and best practices. The skills reference in Anthropic's claude-code-setup plugin describes two ways that a skill gets invoked. Claude can invoke it automatically when it is relevant, or the user can invoke it directly by typing a slash followed by the skill's name:

```
/skill-name
```

Tomás does not have to write everything himself either. Some pre-built skills are available through official plugins, which he installs with this command:

```
/plugin install
```

The commit-commands plugin, for instance, supplies a skill named commit for creating git commits with proper messages.